A real-estate listing writer calls Claude through `/v1/chat/completions` and charges each agency's own Claude organization. Its handler looks for a specific reason such as `user_profile_billing_not_authorized` and never finds one.

On that endpoint, linked billing (Claude Platform OAuth, in beta) doesn't send its error codes. The error has a different form: `error.type` is `invalid_request_error`, `error.code` holds the error type, such as `billing_error`, and the request ID is in the `x-request-id` header. The handler should match on the HTTP status and `error.code`.

This gives less detail than `/v1/messages`, which reports the code in `error.details.error_code`. On `/v1/chat/completions` the two `402` errors look alike, and the `403` errors do too, so the developer has to check every cause that fits the status. A `401` for an access token is an exception and uses the `/v1/messages` form.